How hard should the model think when grading wine-and-food pairings? A sommelier training app settled that question on Claude Opus 5.5 after weeks of trials, and its developer hopes to copy the answer to Claude Opus 5.6.

The control in question is effort, which sets how much thinking the model does. Claude Opus 5.5 and Claude Opus 5.6 offer the same five effort levels, and both default to `medium`. The old value is accepted, so no error signals a problem. A level, however, doesn't represent the same amount of thinking on the two models, which means the earlier trials don't transfer. The developer should begin at `medium` on Claude Opus 5.6, run the app's own pairing tasks at several levels, and choose from those results.